Much of an 8D report's opening already exists in the nonconformance report (NCR): the people involved, the measured facts of the defect, and the containment plan. From that record comes a suggested team for the owner to edit (who found it, who owns quality), a problem description quantifying what, where, when, how many and against which requirement, and containment listed by location with completed steps noted. These become D1, D2 and D3 when the Claude for Manufacturing plugin's root-cause-capa skill drafts the 8D.